A warehouse coordinator named Felipe pastes stock counts into Claude every morning, then retypes Claude's suggested reorders into the inventory system by hand. He would rather have Claude work inside that system.

Custom connectors fit this job, because they link Claude directly to a person's own tools and data sources. There are two routes. Felipe can point Claude at an existing remote MCP server, meaning an internet-hosted server that speaks the Model Context Protocol, if one exists for his inventory software. Otherwise, his company can build its own remote MCP server, which works for any tool.

One caution comes with this. A custom connector can reach services that Anthropic hasn't verified, and after the connection is made, Claude can both access those services and take action in them.